**Our research agent on the Claude API runs for hours and its transcript keeps creeping toward the context limit. Starting over loses all its progress. Is there a platform feature for this?**

Yes, compaction. It automatically summarizes older context as a conversation approaches the context window limit, which extends the effective context length for long conversations and long-running tasks. For a hands-off setup, look at threshold compaction, the automatic form. You set a token threshold on the request, and the API writes the summary once input tokens reach that number. Your agent then carries on from the summary in place of the full raw history. Threshold compaction is in beta, and on the Messages API it uses the beta header `compact-2026-01-12`.